The `mcp-tunnel` Secret stays in place during the cleanup that follows a domain or ID correction on a Helm install of a Claude Enterprise MCP tunnel. The Secret to delete is a different one: the old connect token Secret, whose name you recorded from `tunnel.connectTokenSecret`. Delete it only if you stored a new connect token during the correction. For an install with another install name, that name replaces `mcp-tunnel`.